**"Block always wins" is how I remember Claude Tag domain rules. Is that accurate?**

Only within one level. In an Anthropic-hosted environment, Agent Proxy checks channel, workspace, Slack-defaults and wider Bundles in turn and stops at the first level with a match. There, a block entry refuses the request even if an allow entry or Bundle credential also matches. When only an allow entry or credential matches, the request goes through.

Across levels, the narrower one normally decides. Say a workspace's Bundle blocks `api.example.com` and a Bundle attached to a channel allows it: that channel still reaches the host. Read-only entries can alter this with a priority that the Claude Tag API (beta, Claude Enterprise only) doesn't show.